**`claude mcp get` hides secret values**

`claude mcp get`, a Claude Code command for MCP servers, was changed in version 2.1.346 on December 11, 2026 to hide secret header values and secret environment values. An `Authorization` token is one example. Scripts that read such values from the command's output receive this placeholder instead:

```
[REDACTED]
```